**Frontend dev here. I want certain steps of my Claude API agent to appear as proper UI components instead of raw text. How do people set that up?**

Promote the action to a dedicated tool. Claude doesn't know your UX surface; it emits tool calls, and your harness decides how to display them. A dedicated tool tells the harness exactly which action is happening and supplies typed arguments, so you can attach custom UI to it. Claude Code is a working example: it makes question-asking a tool, which lets the question render as a modal and present options. Bash offers much less to build on, because every action reaches the harness as the same kind of opaque command string.